**Once I connect 1Password to Claude Duet, it can use any of my logins whenever it likes without asking me. Correct?**

That's mistaken. With the 1Password connector for Claude Duet, you approve each login request, and you do it in 1Password. When Claude Duet asks for a login, you see which site it wants to sign in to. You then have two options: choose the login that Claude Duet may use, or deny the request. Approval happens request by request, so connecting the two products doesn't hand over your saved logins in advance.